Wei, a developer for an electronics retailer, has been asked to make support react when something happens in chat. The team wants to know when a visitor starts a conversation or asks for a person, without someone watching the inbox constantly.

The WooCommerce Customer Support by Chatway plugin in the Claude marketplace includes the `chatway-real-time-events` skill for this. It subscribes to Chatway MCP Events and handles the incoming event callbacks, which are the notifications that arrive when an event occurs. The event examples given for the skill are new conversations, visitor messages, assignments, resolutions and human handoff requests.

Two of those, new conversations and human handoff requests, are the ones Wei's team asked about. With the plugin added, Wei can ask Claude to set up the subscription and handle those callbacks.